**I just flashed my first claude-desktop-buddy and I'm a bit lost. How do I get the Claude app to see it, and will I need to repeat that every day?**

Pairing takes a few steps in the Claude desktop app:

1. Enable developer mode with Help → Troubleshooting → Enable Developer Mode.
2. Open the Hardware Buddy window with Developer → Open Hardware Buddy….
3. Click Connect and pick your device from the list.

On macOS, a prompt for Bluetooth permission appears on first connect, and you need to grant it.

You won't have to repeat this daily. Once the claude-desktop-buddy device is paired, the bridge between the app and the device reconnects automatically whenever both sides are awake.